**Must the identity token be a file, and is the service account ID required?**

*Configuring CI for Anthropic's Admin API with federation. Our runner hands me the JWT as a string, and I don't have the `svac_` ID handy.*

Neither blocks you. The JWT can go in `ANTHROPIC_IDENTITY_TOKEN` directly, as an alternative to a path in `ANTHROPIC_IDENTITY_TOKEN_FILE`. `ANTHROPIC_SERVICE_ACCOUNT_ID`, which names the rule's target service account, is optional. You do need the ID of the `org:admin` federation rule and your organization's UUID:

```bash
export ANTHROPIC_FEDERATION_RULE_ID=fdrl_...       # the org:admin rule
export ANTHROPIC_ORGANIZATION_ID=<org-uuid>
export ANTHROPIC_SERVICE_ACCOUNT_ID=svac_...       # optional
export ANTHROPIC_IDENTITY_TOKEN_FILE=/path/to/jwt  # or ANTHROPIC_IDENTITY_TOKEN
```

With these set, an SDK client built with no arguments, or the `ant` CLI, handles the token exchange. A JWT with a `jti` claim is accepted only once by default, so each new process and refresh needs a fresh one.